Email alerts on a self-hosted Claude Managed Agents server come from risk detection, the feature that looks for high-risk sessions in a daily check. It writes to you in two cases: when that check finds new high-risk sessions, and when it pauses an agent. The messages go out through an SMTP server that you connect to your Managed Agents server. You make this connection a single time, on the server, and it has to be finished before risk detection is turned on.